**When an agent's notes file keeps growing**

A notes file that gains entries in every session gets larger over time, and limiting it is the application's responsibility. The application should monitor file sizes and enforce a maximum. Reading can be bounded too: return only a capped number of characters from a `view` request, and Claude fetches the later parts through `view_range`. These safeguards belong to the handler for the Claude API's memory tool, a client-side tool in which Claude requests operations on files under `/memories` and the developer's code runs them.